Listing, getting, setting, and deleting user secrets are four operations that each have a tool name in CodeWords, a plugin in the Claude marketplace for building automations and websites from conversation. In that order, the tools are `list_user_secrets`, `get_user_secret`, `set_user_secret`, and `delete_user_secret`. They sit on the CodeWords listing alongside the plugin's service tools and workflow tools.